**Data and access in self-hosted Claude Managed Agents: what the guide answers**

*Data and access in self-hosted Claude Managed Agents* is a Claude Platform guide with two subjects. One is outbound data, meaning what leaves your network when you run Claude Managed Agents on your own server. The other is reachability, meaning who can reach that server. It is a suggested next read after risk detection, the feature in which Claude reviews agent sessions daily. Each risk detection check sends the content of every reviewed session to your inference provider, including any credential that appears in a tool result.